**Q: I keep a table of API error codes by Anthropic C# SDK version. What were the new ones in 13.12.0 and 13.15.0?**

Version 13.12.0 (2026-11-20) had a single feature: the `image_dimensions_too_large` error code.

Version 13.15.0 (2026-11-30) made three additions, each tied to a different area:

- `api_key_requester_unconfirmed`, added to the Admin API
- `user_profile_cleared`, added to workspace updates
- error codes for cost report size limits

For your table, `image_dimensions_too_large` needs at least 13.12.0, while the two named codes and the cost report size limit codes need at least 13.15.0.